Lena wrote a proposal to change the Model Context Protocol (MCP) specification, and it has been accepted. She assumes she has until release day to finish the reference implementation and get the pull request merged.

Her real deadline is the soft freeze, 2.5 months before the release. At soft freeze, review closes and the release scope is fixed. Every SEP (a proposal for the specification) included in the release must by then have Final status and be merged. A SEP reaches Final when its sponsor has verified all required artifacts, including the specification changes, the reference implementation and any required conformance tests.

At soft freeze the release managers publish the frozen scope and the list of deferred proposals. Lena schedules her remaining work against that date, because the release date does not move for unfinished proposals.